The MCP SDK Working Group is a working group of the Model Context Protocol (MCP) project. Its mission is to keep the official MCP SDKs consistent, conformant, and current with the MCP specification. It does this in three ways: it coordinates the implementation of new protocol versions across programming languages, it governs the SDK Tiering System, and it establishes shared design patterns where they make sense. The intended result is that developers get a coherent experience across the SDKs while each SDK remains idiomatic to its own language.